`zoomphonecall://` and `zoomphonesms://` are Zoom Phone URI schemes. The `build-zoom-phone-integration` skill in the partner-built Zoom plugin (Anthropic's knowledge-work-plugins repository) names them in its routing guardrail as the method to use when a user needs click-to-dial or SMS launch from an external UI. The two schemes are written as follows:

```
zoomphonecall://
zoomphonesms://
```